Paying the cache-write premium on every Claude API call while never getting a read is the result of caching a prompt with no reusable prefix. Consider requests whose opening 1K tokens are unique each time: since prompt caching reuses only identical leading content, there is nothing to match. For such workloads the right choice is to skip caching and omit `cache_control`.